To contain the blast radius of any single compromise (the extent of the damage it can do), an organization constrains what each identity is able to access. A database administrator, for example, has no need to reach the email server, so that access is not granted. Giving each identity just the minimum access that a specific task requires is what Anthropic's guide on Zero Trust for AI agents calls least privilege, one of the three principles defining Zero Trust.